The `submit-solution` skill in anthropics/cwc-workshops retrieves a StockPilot workshop attendee's final eval score with one shell pipeline. It selects the most recent file matching `evals/reports/*/starter.json` using `ls -t` and `head -1`, passes the contents to a Python one-liner, and prints the `score` field formatted as a percentage.

```bash
ls -t evals/reports/*/starter.json | head -1 | xargs cat | python -c "import json,sys; d=json.load(sys.stdin); print(f'{d[\"score\"]:.0%}')"
```